A PDF sent to the Claude API has its pages turned into images on the server, at sizes outside your control. Coordinates that Claude returns for those pages can't be reliably mapped back onto them. Recovering the size Claude processed requires knowing the pixel dimensions of the uploaded image, which rules out the technique of rescaling coordinates after the response for PDF uploads. The supported route is to convert each page to an image in your own code and pre-resize it to the model's limits.